# Worked example: building the expected-CA list after an MCP tunnel leak

A Claude Enterprise Owner has revoked a leaked MCP tunnel token. The engineer now lists the certificate authorities (CAs) that should be on the tunnel, so that the Owner can compare the list with **Certificates** on the tunnel's page.

The tunnel has four deployments:

| Deployment | How the engineer handles it |
|---|---|
| Helm install named `mcp-tunnel` | Prints the CA fingerprint using that name and its cluster context |
| Stopped Helm install with another name, on the same cluster | Prints its fingerprint too, with its own name in place of `mcp-tunnel` |
| Docker Compose install | Prints the fingerprint from that install's deployment directory |
| Host added to the Compose install | Uses its first host's CA |

Stopped installs count, as do installs that share a cluster or host. Unless a step says otherwise, Helm commands assume `values.yaml` and the name `mcp-tunnel`. An install managed by Argo CD or `kubectl apply` (Kustomize included) would follow the Helm instructions wherever its tool has none of its own.

Printed fingerprints can miss an old CA that a proxy still uses, so the engineer and the Owner review the history together. On the Compose install, a CA replacement is unfinished, and the added host's proxy might still serve the old server certificate. The engineer adds the old fingerprint from the team's records. A failed replacement or a lost CA would be treated the same way when a proxy might still serve the old certificate. So would an install that has ever connected and prints either nothing or a fingerprint missing from **Certificates**.

Had the team returned to the old CA while a proxy, on an added host or otherwise, might still serve a certificate from the new one, the new CA's fingerprint would go on the list.